A platform lead at a game studio has four wishes on a whiteboard: never touch the release bucket, no force pushes unless someone asks, scratch branches excepted, and the build server is ours. Each wish matches one string-array list in `autoModeRules`, the key of Claude Desktop on 3P (third-party mode, since version 6.28899.2) that steers Auto mode, where Claude decides which actions need approval.

- `hard_deny`: actions blocked even when the user asked for them.
- `soft_deny`: actions blocked unless the user asked for them.
- `allow`: exceptions to the soft deny rules.
- `environment`: the hosts, repositories and services that Auto mode trusts.

```json
{
  "hard_deny": ["$defaults", "Deleting from the release bucket"],
  "soft_deny": ["$defaults", "Force pushes"],
  "allow": ["$defaults", "Force pushes to scratch branches"],
  "environment": ["$defaults", "Build server build.example.com"]
}
```

Starting each list with `$defaults` keeps the built-in rules. A model applies the lists, so they are not a hard boundary.